**WebFetch permission rules in Claude Code**

A WebFetch rule with a `domain:` prefix is matched against the hostname of the URL that Claude requests:

```text
WebFetch(domain:example.com)
```

Matching ignores letter case. A trailing `.` is stripped from both the rule and the hostname, so `example.com.` and `example.com` count as the same host. Rules can contain `*` wildcards, but wildcards match fetches only in Claude Code v2.1.172 or later.